At a bike-share company, the rule is that nothing automated lands on `main`. The backend team still wants agents to take the dock-availability service from GitHub and submit fixes somewhere that humans can look them over.

In self-hosted Claude Managed Agents, two keys in the server's settings file express this rule:

```yaml
git:
  allowed_hostnames:
    - github.com
  allowed_push_refs:
    - refs/heads/agent/
```

`allowed_hostnames` lets sessions clone from GitHub, and `allowed_push_refs` lists where they may push. Because the entry ends in `/`, it covers every branch beneath `agent/`. A push to `agent/fix-tests` is permitted, and a push to `main` is not.

The permission includes force pushes, which can erase the history of any branch under `agent/`. Only the Git host can block those, so the team protects important branches on GitHub. They then apply the settings change to the server.